**Two ways to wait for a new Zoom user to activate**

A Zoom user created with the `create` action has to activate before a meeting is scheduled for them, so provisioning code needs some way to wait. One choice is to poll the user's status, and the other is to receive a webhook when activation happens. These are the two approaches in Step 2, "Wait for User Activation", of the "User and Meeting Creation Chain" use case in the Zoom plugin (`partner-built/zoom-plugin` in Anthropic's knowledge-work-plugins repository). Polling carries the label "Simple" there, while the webhook carries the label "Production recommended".